**Q: I wrote a check for truncated advisor guidance and it never fires. I haven't configured any cap on the tool. Bug?**

That's expected. The Messages API's advisor tool (beta), where an executor model consults a stronger advisor model, reports truncation only when you set `max_tokens` on the advisor tool definition.

With a cap in place, a call that hits it gives two signals. The result block carries `stop_reason: "max_tokens"`, and the API appends a marker naming your cap to the advice text, for example `[Advisor output truncated at max_tokens=2048.]`. The executor gets that marker in its own context. Your client can read it too when the advisor returns a plaintext `advisor_result`. Base your check on `stop_reason`, since it appears on both result variants.